**Still pinned to `claude-opus-4-5-20251101`. Must I upgrade to get context editing, and what could I move to later?**

No upgrade is needed; that model is supported. Context editing (beta, header `context-management-2025-06-27`) works on the Claude API with these models:

- **Opus:** `claude-opus-5-6`, `claude-opus-5-5`, `claude-opus-5`, `claude-opus-4-8`, `claude-opus-4-7`, `claude-opus-4-6`, `claude-opus-4-5-20251101`
- **Sonnet:** `claude-sonnet-5-6`, `claude-sonnet-5-5`, `claude-sonnet-5`, `claude-sonnet-4-6`
- **Haiku:** `claude-haiku-5-5`, `claude-haiku-4-5-20251001`
- **Fable:** `claude-fable-5-2`, `claude-fable-5-1`, `claude-fable-5`
- **Mythos:** `claude-mythos-5-2`, `claude-mythos-5-1`, `claude-mythos-5`, `claude-mythos-preview`

Moving to any model ID in this list keeps context editing available to you.